**Annotated teardown: what each stage removes from a self-hosted Managed Agents cluster**

Removing self-hosted Claude Managed Agents from Kubernetes ends with the loss of two namespaces: `cma`, home of the dispatcher and sandbox pods, and `cma-server`, home of the servers.

**Stage 0: save.** All sessions, new or old, lose their `/workspace` files, so copy anything needed now. Secrets vanish too, as does a database hosted in either namespace. An outside database survives, and reusing it takes its password, the encryption key, and any earlier keys held in `CMA_STORE__CREDENTIALS_ENCRYPTION_KEYS_RETIRING`. Find them in the Secrets `cma-server-db` and `cma-server-keys`, or under the earlier object names if the server values file sets `earlierNames: true`.

**Stage 1: stop the dispatcher and delete the sandboxes.**

```bash
kubectl -n cma scale deployment/cma-dispatcher --replicas=0
kubectl -n cma delete sandboxwarmpools --all
kubectl -n cma delete sandboxclaims --all
```

GKE clusters need one more line: `kubectl -n cma delete sandboxes --all`.

**Stage 2: wait.** Keep rerunning this until no sandbox, sandbox pod, or sandbox volume is listed. Pods named `cma-egress`, if any, remain for now.

```bash
kubectl -n cma get sandboxes,pods,pvc
```

**Stage 3: remove the charts and namespaces.**

```bash
helm uninstall cma --namespace cma
helm uninstall cma-server --namespace cma-server
kubectl delete namespace cma cma-server
```

**Stage 4: check the disks.** The storage class's reclaim policy decides whether storage outlives its volume. With `Retain`, the disks behind the deleted volumes still exist, and removing them is up to you.